An IT administrator supports a group of engineers who use Claude Code, and one of them reports that the tool "started behaving differently" in the middle of a session. The administrator suspects that someone or something edited a settings file, and wants a way to notice when that happens.

Claude Code offers a `ConfigChange` hook for this. Hooks are user-defined shell commands that run on lifecycle events, and this event lets a command track when settings files or skills files change during a session. The hook's matcher narrows it by configuration type and accepts `user_settings`, `project_settings`, `local_settings`, `policy_settings`, or `skills`. To follow only the project's settings, the administrator would use `"matcher": "project_settings"`. The tracking has a gap to keep in mind, because some changes skip the hook.